Grants for nonprofit organizations and fellowships for individual innovators are the two ways one Asia Pacific nonprofit pursues its aim of solving social problems with technology. That organization is Brian Impact Foundation. It appears among Anthropic's customer stories as a small Claude Platform customer, in a case study about its search for the next generation of social innovators.